# Troubleshooting: a request is missing from Claude Tag's network events export

**Symptom.** You downloaded an export from the **Network events** tab of the Claude Tag Activity page, and either a request that you expected is absent or an entry has no response status.

**What the export is.** The tab provides an hourly JSON export of the outbound requests that Claude made through Agent Proxy. You select a date and an hour to download it.

**Cause 1: the traffic is excluded.** Some Git and MCP traffic isn't included in the export.

**Cause 2: the export is best effort.** A request can go through without producing an entry. An absent entry therefore doesn't show that Claude didn't make the request.

**Cause 3: a self-hosted Agent Proxy forwarded the request.** When a self-hosted Agent Proxy forwards a request itself, the entry records Anthropic's answer to the proxy. It doesn't record that the proxy sent the request, and that is why it carries no response status.

**Resolution.** To establish whether Claude made a request to a connected service, consult more than one record:

1. Check the network events export for the relevant date and hour.
2. Check the audit log of the connected service itself.
3. If your organization is on the Enterprise plan and has the Compliance API enabled, check the session's transcript as well.

For the third step, list the Claude Tag sessions through the Compliance API and read the transcript of the one in question. It includes Claude's tool calls and their results, along with the text of prompts and Claude's responses.